Async tools are a feature of Claude Managed Agents, which is in beta under the header `managed-agents-2026-04-01`. They let a client run a slow custom tool in the background and keep sending messages to the agent while that tool is running. Take a release agent with a `deploy` tool: once the deploy has started, the client can ask for a release note, and the agent can draft it in the same session before the deploy finishes.